One ambiguous word in a long request sent Claude Code in the wrong direction. Lena, a student building her thesis website, dreads typing the whole paragraph again just to change that word.

She doesn't have to. In Claude Code she runs `/rewind` to open the rewind menu, selects that prompt, and chooses **Restore conversation**. The original prompt from the selected message is put back into the input field, where she can edit the word and send it again, or re-send it unchanged.

The prompt comes back this way after restoring the conversation and also after choosing **Summarize from here**, which compresses the conversation from the selected point forward. **Summarize up to here**, which compresses the earlier part, behaves differently: it leaves her at the end of the conversation with the input empty.